**What an MCP discovery call returns**

To choose a protocol version for later requests, a Model Context Protocol (MCP) client reads a string array, `supportedVersions`. To see what the server can do, it reads `capabilities`; to identify the server software, `serverInfo`; and for usage guidance, `instructions` if present. SEP-2575 (2025-06-18, Final, superseded in authority by the current specification) bundles these four fields into `DiscoverResult`:

```ts
export interface DiscoverResult extends Result {
  supportedVersions: string[];
  capabilities: ServerCapabilities;
  serverInfo: Implementation;
  instructions?: string;
}
```

The client obtains it by sending a `DiscoverRequest`, whose `method` is `"server/discover"` and whose `params`, if sent, are an empty object.